An infrastructure developer at a ferry-timetable service has two small jobs. One loads every agent into a YAML-based tool. The other writes a plain text file with one agent name per line. He expects to stitch fragments together by hand.

With the `ant` CLI for Claude Platform, `--format yaml` already produces one YAML list out of a list command's items, or out of a stream's events, and a YAML parser can read it directly:

```bash
ant beta:agents list --format yaml
```

For the text file, he selects a string with `--transform`, which takes a GJSON path, and adds `--raw-output`. The selected strings then print as plain lines instead of as a YAML list:

```bash
ant beta:agents list --transform name --format yaml --raw-output
```

Agents are in beta, which is why both commands use the `beta:` prefix.